**Ticket to the cloud security team: a role for requesting Bedrock ZDR access**

**Summary.** We want to offer zero data retention (ZDR) to eligible customers whose Claude requests run through Amazon Bedrock. Twelve AWS accounts need access to the Zero Data Retention for Platforms program. With that many accounts, we will use the AWS CLI, not the Bedrock console.

**Scope.** The request is made once in each account and is not repeated per region. A later stage works differently: checking models and setting the retention mode happens in every AWS region we use, and only in accounts that have ZDR.

**What the role needs in each account**

- The permissions `sts:GetWebIdentityToken` and `sts:TagGetWebIdentityToken`.
- The ability to run both commands below, from AWS CLI 2.42.0 or later.
- Sessions longer than an hour, because the session must have at least one hour left.

```bash
aws iam enable-outbound-web-identity-federation

aws bedrock start-trusted-access-program-account-application \
  --program-identifier anthropic-zdr-platform \
  --region us-east-1
```

**Why the IAM command is there.** Outbound identity federation lets AWS confirm to Anthropic that the account is ours. Where it is already on, AWS returns a `FeatureEnabled` error.

**Scheduling.** The second command returns an `applicationToken`, which goes into a link to the Anthropic Verification Portal. That link works for an hour. Once the portal opens, our Anthropic admin has 10 minutes to sign in, link the account and accept the terms. If that window closes, we request access in AWS again.

**Two results we might see**

- `ResourceNotFoundException` from the second command means that AWS doesn't offer the program to that account. We send the AWS account ID to our Anthropic account team.
- A console page that lacks the program, the **Request access** button or the **Opt in** button is only a reason to use the CLI.